**Q: Ramp only uses AI agents for writing code, correct?**

No, the use is broader. Ramp runs agents across its entire engineering lifecycle: writing code, reviewing it, monitoring production, and root-causing incidents (tracing them to their underlying cause). This comes from the episode of Office Hours with Boris Cherny featuring Ramp CTO Rahul Sengottuvelu and Staff Software Engineer Austin Ray. Their conversation with Cherny, who created Claude Code at Anthropic, covered Claude Code setups, loops versus dynamic workflows, and building with future models in mind.